Copy generation is a key feature of the Attentive MCP server, the plugin that connects an Attentive account to Claude and other AI assistants. It drafts message copy that follows either the brand voice settings of the account or guidance that the user provides. The same feature area also creates tracked short links, according to the plugin's listing in the Claude marketplace.